Under the unrecorded-CA exception, the Owner of a Claude Enterprise MCP tunnel does three things in the tunnel check: revokes no certificate on that tunnel, contacts the Anthropic account team, and still checks the tokens. The exception covers a certificate authority (CA) for which an additional-CA case applies (such as a lost CA, an unfinished replacement, or a return to the old CA), which a running proxy might still serve, and whose fingerprint you have no record of.